William Grant & Sons' distillery on Scotland's west coast cut downtime and increased output after deploying Resolve, the Claude-based AI assistant from IFS Nexus Black. The team estimated that the changes would save £8.4 million a year at that one site alone. The figure is a projection with a condition attached: it applies once they are in business-as-usual mode.